**Our environment variables stopped applying after a client joined the Slack channel as a guest. Is something broken?**

Nothing is broken if that channel uses **Channel only** for Claude Tag's **How should Claude work in channels with guests** setting. Under that value, a session in a channel with a Slack guest runs on the standard environment instead of the environment you set on the scope.

Three parts of your chosen environment drop out while the guest is present: its setup script, its environment variables, and its network access level. New conversations started when the channel has no guest get the same access as under **Full access**. All of this assumes the **New** Claude Tag version; under **Legacy (disabled)**, a guest channel is treated as **Restrict** and Claude wouldn't be replying.